A family office has asked Aisha for a short first-look document on a listed retailer, to decide whether it deserves deeper work. The example she has seen of Claude writing such a document featured Microsoft, and she wonders whether a retailer would work too.

Claude's single-company investment memo workflow is not tied to Microsoft. It applies to any public company with sufficient data coverage, so the question for Aisha is whether her retailer is well covered. The memo is created entirely from publicly available data through Claude's integrations, which must be enabled.

She follows three phases: retrieve the financial data, analyze it, and have Claude create the memo. The output is a concise investment memo suitable for investment committee review or for initial screening, which is what the family office requested.